"If the speech stops halfway and we continue it, do we pay for the first half as output again?" The founder of a keynote-writing service asks this before approving continuation logic for long speeches.

With Resumable Messages, the beta Claude Platform feature that resumes a paused turn, no output counts toward `output_tokens` twice. Summing `output_tokens` from `usage` across the turn's requests counts each piece of output once.

One situation does raise the output bill. If text is refused and another model starts that refused text again, the service pays for the output of both models. The founder should also read the input side separately: on a resuming request, the earlier output that the model sees is billed as input.